Sam is a junior technician at a news agency, asked to get the managed Claude app onto company-owned iPhones enrolled in Microsoft Intune. He has never added a store app before.

The app is Claude for Intune, the managed version of Claude for iOS for Enterprise plan organizations. In the Microsoft Intune admin center, Sam follows these steps:

1. Select "Apps", then "iOS/iPadOS" under Platforms.
2. Click "+ Create", choose the App type "iOS store app", and click "Select".
3. Search for "Claude Intune" and click "Select".
4. In App Information, set Minimum operating system to iOS 18, then click "Next".
5. Under Assignments, add user or device groups: Required installs it automatically, and Available for enrolled devices offers it in Company Portal.
6. Click "Next", review and create.

An app-protection policy must be in place before anyone signs in, or employees are signed out right away.